Enterprise Frontier Safeguards zero data retention (EFS ZDR) has an eligibility requirement on both sides: the company building on Claude and its customers each need to be eligible before it can be offered. Anthropic said on December 17, 2026 that companies eligible to offer it will be notified with instructions on how to get started. Those not eligible yet can register interest or talk to their account team. In the meantime, such customers can use Claude's most capable models in the product under the default data retention policy.